The Claude for Nonprofits plugin is a set of skills and connectors that Anthropic released on October 26, 2026, after building it with about 30 nonprofits. It has three jobs. It helps a team set up Claude responsibly, using the organization's own context and policies. It supports fundraising from the research stage through reporting. It also takes on the operational work that stretches small teams, in areas such as marketing and hiring.